`mcp-client-2026-11-21` is the beta header for images in MCP (Model Context Protocol) tool results, which the Anthropic Go SDK added in version 2.25.0 on 2026-12-18. It is sent in place of earlier MCP beta headers. In the beta types, each item of `mcp_tool_result` content became either a text block or an image block, so Go code written on the assumption of text must inspect every item's type.